An engineer migrating a Claude app from an older model and prompt, with an eval in hand and lower cost as the goal, may want to start by dividing the work among several models. That idea belongs at the very end of the search. It gets attention only once a preflight has examined the shape of the task, and in most cases it is never worth adopting. In the cost-reduction search order this lever is called multi-model topologies, and it is Step 6.